Priya runs IT for a city planning department. Everyone should have the department's memo-writing package without lifting a finger, while a zoning-research package matters to only a handful of planners. She has been drafting install instructions for both.

Claude for Government covers both cases with a plugin's install behavior. Every plugin on the **Plugins** card, under **Settings > Config** in the admin portal, has one of two:

- **Auto-install** installs the plugin on every member's Claude Desktop without the member doing anything. This fits the memo package.
- **Members choose** offers the plugin to members, who install it themselves from their organization's plugins in Claude Desktop. This fits the zoning package.

For a skill or a single plugin package, Priya picks the behavior in the upload preview. To change it afterward, she sets the new behavior on the plugin's row and saves the change.